**`with state:` and `using (state.Use())` for `BetaFallbackState`**

`BetaFallbackState` is the state object of the Claude SDKs' beta refusal fallback middleware, which retries refused requests on another model. Python and C# both pass it by wrapping the call in a scoped block.

Python:

```python
state = BetaFallbackState()
with state:
    ...  # beta Create a Message call
```

C#:

```csharp
var state = BetaFallbackState.Create();
using (state.Use())
{
    // beta Create a Message call
}
```

Python constructs the object directly, while C# obtains it from `Create()`.